`Inherit` is a value offered by several settings on the Advanced tab of a Claude Tag scope, where a scope is the organization-wide Slack page, a paired workspace, or a Slack channel. Choosing it makes the setting follow the scope above. `Environment`, the cloud environment that a scope's sessions run in, can also come from higher up: a channel with none of its own may still run sessions on an environment set on its workspace or on the Slack page.